Setup for a Claude Enterprise MCP tunnel stores values, and a stored value that turns out to be mistaken can be corrected afterward. The tunnel is what lets claude.ai members use an organization's private Model Context Protocol (MCP) servers, with a stack of containers running in the organization's network. This correction applies when the tunnel was set up with the wrong domain or the wrong ID.